When a single day's Claude API usage is spread over more groups than the legacy cost report is able to return, a request to `GET /v1/organizations/cost_report` is rejected with a 400 status. The way forward is given in the error's message text, which points to a different endpoint to call. To recognize this failure in code, check whether `error.details.error_code` in the body equals `too_many_report_groups`.